**Permitting a single server address behind a tunnel**

To name one host or one subnet as a permitted target for the proxy, list a single IPv4 address or an IPv4 CIDR range. Without such a list, MCP tunnels on Claude Platform (research preview) allow the RFC1918 private ranges. The list cannot be combined with the switch that removes validation altogether, `upstream.disable_ip_validation`, whose default is `false`. The field that holds the list is `upstream.allowed_ips`.